**Where to read about how Anthropic works with Amazon**

Someone who wants details on the relationship between Anthropic and Amazon should go to the press release that the Claude Help Center links to. The link appears in a short article within the Help Center's Amazon Bedrock collection, carrying the date March 16, 2026. Apart from pointing to the press release, the article offers no particulars of its own. The name it gives the relationship between the two companies is a strategic collaboration.